A platform engineer watches an AI coding agent activate an isolated Python environment in one step and install packages in the next. The second step fails in a confusing way, although the agent is plainly in the right folder.

The τ-bench setup guide for Anthropic's Picking the Right Model workshop warns about this. In most harnesses, shell state does not persist between separate Bash tool calls. The working directory is preserved, so `cd` into the repository sticks, but `source .venv/bin/activate` does not carry over. Running `pip install` or `tau2` without re-activating hits the system Python.

The guide offers two fixes. One is to chain every command with `&&` after activating:

```bash
source .venv/bin/activate && pip install -e .
```

The other is to call the venv binaries, `.venv/bin/pip` and `.venv/bin/tau2`, by absolute path, which removes the need to activate.